**Q: The practice-setting question in product-legal's setup is only a label for my profile, right? It doesn't change anything downstream?**

That's mistaken. In the `cold-start-interview` skill of the product-legal plugin (from Anthropic's anthropics/claude-for-legal repository), the practice-setting answer feeds the escalation matrix, the routing that says where an issue goes when it needs someone else's judgment. Every skill in the plugin uses that matrix. In-house users are asked about routing to the GC (general counsel). For solo practitioners, "escalate" is mapped to "consult outside counsel." Clinics route to a supervising attorney. The setting you pick therefore decides what escalation means across the plugin's skills.